**Glossary: approve again, link again**

These two terms appear in the recovery rules for Linked billing, the beta Claude Platform OAuth feature that bills Claude usage to a customer's own Claude organization.

* **Approve again:** The customer goes through the approval they saw when they first linked. The developer reuses their existing user profile and doesn't unlink them beforehand.
* **Link again:** The developer follows the separate procedure for linking a customer again, which covers each case.

The terms aren't interchangeable, so follow whichever one a given rule names.